When work wraps up, Jonas wants two things to happen: a look over the configuration and a message to his teammates. The infrastructure contractor is unsure whether his Claude Code plugin needs a separate entry for each.

It does not, judging by the advanced example in the plugin-structure skill of Anthropic's plugin-dev plugin (claude-plugins-official repository). The `hooks` field of an entry is an array, so a single matcher entry can hold several hooks. In the example's `hooks/hooks.json`, the `Stop` entry with matcher `".*"` lists `hooks/scripts/quality/check-config.sh` with `"timeout": 45` and `hooks/scripts/workflow/notify-team.sh` with `"timeout": 30`, each keeping its own timeout:

```json
"Stop": [
  {
    "matcher": ".*",
    "hooks": [
      {
        "type": "command",
        "command": "bash ${CLAUDE_PLUGIN_ROOT}/hooks/scripts/quality/check-config.sh",
        "timeout": 45
      },
      {
        "type": "command",
        "command": "bash ${CLAUDE_PLUGIN_ROOT}/hooks/scripts/workflow/notify-team.sh",
        "timeout": 30
      }
    ]
  }
]
```